`DirectoryAdded` is a Claude Code hook event that fires when a working directory is added in the middle of a session. Two routes trigger it: the `/add-dir` command and the SDK `register_repo_root` control request. Hooks, the user-defined handlers that Claude Code executes automatically at lifecycle points, can be registered on this event to respond to the addition.